No single method changes language versions across Python, Node.js and Ruby in the cloud sandboxes of Claude Managed Agents (beta). For two of the languages, the current shell itself is switched by sourcing a script; for the third, nothing is switched and another command is called. Ruby takes the first route through that version's `use-ruby-*` script on `PATH`, and Node.js 24 does so through `source use-node-24`. Python takes the second route, with version-named commands such as `python3.12`.